**Running customers' token requests in a different workspace**

To have Claude API requests made with customers' own access tokens run somewhere new, each customer needs new tokens after a setting changes. Customers with a refresh token get them through a refresh, and those without one approve again with the same scope. Both come after a wait of a few minutes. The setting is the app's default workspace in Linked billing, a Claude Platform OAuth beta feature. Confirm first that the operator service account (which bills customers) belongs to the target workspace, then use **Change workspace** and **Save** on the app's **Client authentication** tab.